When the deployed Claude app costs less than the cost search predicted, prompt caching can explain the gap. Probes of different model and effort pairings cannot count on sharing a cache, so the numbers they record come out higher than production by the cache rate. A developer running the search either warms each pairing's cache or adds a note to the recorded costs. Figures gathered without warming are known as cache-cold readings.